**Edit details** is the Claude Console option for changing a workspace's name or color. Select the workspace from the list, open the **More actions** menu, shown as three dots, and choose **Edit details**. Update the name or color, then save the changes. The default workspace, which every Claude Platform organization has, cannot be renamed, archived, or deleted.